The `client-comms/` folder in the Claude for Law School Clinics plugin (`legal-clinic`, in Anthropic's anthropics/claude-for-legal repository) stores per-case logs of client contacts and leaves out three kinds of material. It does not contain substantive case analysis, which belongs in the intake, memo and status files. It does not contain drafts of documents, which are kept in separate case folders. Privileged attorney-only notes are excluded as well and stay in whatever the clinic uses for internal case notes.